**Q: Intapp Celeste connector for Claude: how many tools, and which ones start with dc_?**

The Intapp Celeste connector provides 17 tools in total, as shown on its Claude Marketplace listing. Ten of those 17 carry the prefix "dc_". In the order listed, they are:

- dc_list_objects
- dc_list_fields
- dc_find_records
- dc_entry
- dc_lookup
- dc_aggregate
- dc_check_duplicates
- dc_create_record
- dc_update_record
- dc_query

The remaining seven tools have no such prefix, and search_companies and research are two of them. All 17 belong to a connector that the listing describes as letting users search, create and update records across the Intapp Celeste portfolio from Claude.